How should Mei, who leads a small web agency, write down the way to install, run, build and check a client site so that Claude can find it in one place?

The claude-md-improver skill, from the claude-md-management plugin in Anthropic's claude-plugins-official repository, has a templates reference that answers this with a Commands section in CLAUDE.md, the file that keeps project memory for Claude. It documents the essential commands for working with the project as a two-column table, Command and Description, with five placeholder rows:

```markdown
## Commands

| Command | Description |
|---|---|
| `<install command>` | Install dependencies |
| `<dev command>` | Start development server |
| `<build command>` | Production build |
| `<test command>` | Run tests |
| `<lint command>` | Lint/format code |
```

Mei replaces each placeholder with the site's real command. The same reference asks that commands be copy-paste ready, so she writes each one exactly as it is typed.